Separate terms are one of two routes for using supported Covered Models, the models that require data retention, under Legacy zero data retention (Legacy ZDR) in a product for people outside your company. Anthropic's Verification Portal presents them after your Enterprise Frontier Safeguards (beta) application is approved and an organization is set to **Customer use**. If the product is a promptable offering, where users prompt the model and get open-ended responses, only eligible customers may be given this access. The second route, asking your account team or Anthropic support for equal access without those terms, is reserved for companies with no promptable offering.